Editing the history is not among the remedies when an older Claude model can't read thinking blocks that a newer model produced earlier in the same Claude API conversation. What the product can control is which model serves those turns. It can value the older model more and let those turns proceed without the newer reasoning, or value the reasoning more and hold the conversation on its producing model until it ends. The second policy is switching at conversation boundaries, and the loss accepted under the first is called reasoning lost by routing.